Whenever the glossary service of a translation agency is down, the exception escapes the handler and the agent never learns that its lookup failed.

With Claude Managed Agents, the client runs a custom tool and reports the outcome in a `user.custom_tool_result` event. The TypeScript reference custom tool loop (`@anthropic-ai/sdk` 1.19.0 or later, beta namespace) catches the failure and reports it through the same event:

```typescript
let text: string;
let isError = false;
try {
  text = await callTool(call.name, call.input, signal);
} catch (error) {
  text = `Tool failed: ${error}`;
  isError = true;
}
const result = {
  type: "user.custom_tool_result",
  custom_tool_use_id: call.id,
  content: [{ type: "text", text: text || "(no output)" }],
  is_error: isError
};
```

`callTool` is the agency's own function, and `call` is the `agent.custom_tool_use` event. A thrown error goes out with `is_error: true`. A lookup that returns an empty string is sent as "(no output)". The event is delivered with `sessions.events.send`.